The rollout plan for a port operator's new spend dashboard has a blocked first task: "request activation of labeling API." The developer has held off writing the part that assigns a terminal code to each claude.ai project until someone closes that ticket.

There is no activation step to wait for. The feature is project tags, labels on claude.ai projects that classify Claude Enterprise usage and cost, and its Admin API is in beta. A Claude Enterprise organization that is eligible already has access, with nothing to turn on. Access is limited to eligible organizations, so the useful first task is confirming eligibility in the Claude Help Center article [Track spend by cost code with project tags](https://support.claude.com/en/articles/18251257-track-spend-by-cost-code-with-project-tags). One piece of setup does remain: an organization owner creates the tag key, the category to report on, on the tags page in claude.ai.